**Looking for API keys at platform.claude.com as a Claude Platform on AWS user**

Key management for Claude Platform on AWS happens in the AWS Console, at **Claude Platform on AWS → API keys**, so searching the Claude Console for it turns up nothing. Deciding who has access is likewise an AWS job, done with IAM. Claude Code usage does stay in the Claude Console, though it appears on the general **Usage** page. These arrangements stand in for three absent Console pages: **API keys**, **Members**, and **Claude Code**.